Priya has just taken over as administrator of her company's Anthropic organization. The previous admin left a spreadsheet of access levels typed out by hand, and she wants a TypeScript script that reads the real set instead.

The Anthropic TypeScript SDK exposes these as RBAC (role-based access control) roles under `client.organization.rbacRoles`, where `client` is the SDK client. `list({ ...params })` calls GET /v1/organizations/rbac_roles and returns an `RBACRolesPageCursor`. `retrieve(rbacRoleID)` calls GET /v1/organizations/rbac_roles/{rbac_role_id} and returns one `RBACRole`.

```ts
const roles = await client.organization.rbacRoles.list({ ...params });
const role = await client.organization.rbacRoles.retrieve(rbacRoleID);
```

Her script can read roles but cannot change them through this resource, because the SDK lists no create, update or delete methods for RBAC roles.